Two engineers at a travel startup are planning a trip-research agent on a self-hosted Claude Managed Agents server. One wants the agent to look things up on the web and reply quickly. The other is choosing which service the server will call for model inference, and treats that as an unrelated infrastructure decision.

The two decisions are linked. On a self-hosted Claude Managed Agents server, features such as web tools and fast mode depend on the inference provider as well as on the server itself. The engineers should list the features that the trip-research agent needs and check each one against the candidate provider before committing.

Web tools have a second condition: they are off after installation and need a server setting. The team should set them up before it creates the agent.